**Worked Example: Matching HR Questions to Shapes MCP Tool Names**

Shapes MCP links Claude to live HR data. Its listing in the Claude Marketplace says that users can ask about headcount, attrition risk, compensation gaps, time off and more, and receive instant answers with no need to switch tools. This example takes a manager's questions and finds, by name alone, the listed tools on the same subject.

*A question about people.* Suppose the manager asks Claude about headcount. The tools with employee in their names are `get_employees`, `get_employee`, `get_employee_field_types`, `get_employee_field_values` and `employee_insights`. Listed alongside them are `get_current_user`, `get_entities` and `get_profile_picture`.

*A question about structure.* If the manager next asks who reports to whom, two names point to that subject: `get_reporting_chain` and `search_in_hierarchy`.

*A question about time off.* The tool names use the phrase "time away" for this subject, and eight of them carry it:

- Bookings and balance appear in `get_time_away_bookings` and `get_time_away_balance`.
- Reasons appear in `get_time_away_reasons` and `get_time_away_reason_policies`.
- Policy assignments and grants of days appear in `get_time_away_policy_assignments` and `get_time_away_days_grants`.
- Holidays appear in `get_time_away_holidays`.
- The eighth name is `time_away_insights`.

*A question about attendance.* One tool, `get_attendances`, is named for this subject.

All four questions are put to Claude in conversation, which is what the listing's phrase "without switching tools" describes.